Elena streams Claude's replies into a Go terminal app. She wants a running token estimate while the model thinks, and she wants help investigating how her requests use the cache.

The Anthropic Go SDK (anthropic-sdk-go) added a feature for each. The thinking-token-count beta, added in 1.45.0 (2026-05-21), provides estimated tokens in thinking block deltas when streaming; the counts are estimates and suit a progress display. Cache diagnostics arrived as a beta in 1.43.0 (2026-05-13) and went GA in 1.76.0 (2026-09-28), with `diagnostics` on `Message` and `MessageCreateParams`.

Her stream handler may also need `system.message` streaming events, which the client began supporting in 1.52.0 (2026-06-24). Version 1.52.0 is the earliest with all three, and 1.76.0 or later gives her cache diagnostics outside beta.